A React Native app built on the Zoom Video SDK needs two things from the wrapper: something to start the SDK's lifecycle and a way to reach its helper modules. The Zoom plugin, a partner-built plugin for Claude found in Anthropic's knowledge-work-plugins repository on GitHub, explains that the wrapper meets both needs through provider/context plus helper objects. Access to the helpers comes through `useZoom()` or the handler. The lifecycle bootstrap is the job of `ZoomVideoSdkProvider`.